To learn what a company already knows about an account or an issue, Claude can check CRM notes for activity history, previous answers and opportunity details, a connected support platform for past resolutions, known issues and workarounds, and meeting notes. To learn what teammates have said, it can search chat channels, email, and calendar agendas or post-meeting notes. Anthropic's customer-research skill, in the customer-support plugin, names the first group organizational context (Tier 2) and the second team communications (Tier 3).